**Gateway spend-limit support in Claude Code's usage warning**

Gateway spend-limit support was added to the usage warning in Claude Code 2.1.225. When a spend limit set at the gateway is reached, the limit-reached message names three things: the cap, the time at which it resets, and the operator's message. There is a version condition on the gateway side, since the feature requires the gateway to be on 2.1.225.